The `valuation-runner` / Orchestrator tier is part of the three-tier isolation in the Valuation Reviewer managed-agent template, found in Anthropic's anthropics/financial-services repository. It does not touch the untrusted valuation packages that GPs (general partners) provide. Its tools are `Read`, `Grep`, `Glob` and `Agent`, and it has one connector, portfolio, which is read-only.